**Checking Vercel deployments and logs from a channel**

A team that wants to ask Claude in a channel about the state of a Vercel deployment, or about what its logs show, needs Vercel connected to Claude Tag. The piece that provides this is the Claude Tag Vercel connector. Deployment status and logs become available to Claude in every channel that has that connector turned on.